A large QuickBooks transaction of type Deposit with no matching Invoice is something Claude is told to flag so that the user is aware of it. The reason is that money a customer pays up front does not become revenue until the work is delivered. Cash-basis accounting makes the distinction matter less, but the flag still applies. This guidance is the retainer and deposit rule in the QuickBooks reference of month-end-prep, a skill in Anthropic's small-business plugin.